When several plugins live in the same GitHub repository, a developer can't list them all in Anthropic's directory in one pass. Every plugin to be listed is submitted separately, even though the repository is shared. The unit that the developer portal on claude.ai works with is the plugin folder, and each plugin folder is its own submission.